An agent built on the Claude API repairs failing nightly jobs for a data-warehouse team, and it passes nearly every test. A typical test prompt reads: "The loader crashed with this log line, `test_null_dates` fails, look in `load_orders.py`." The team wonders why real incidents go less smoothly.

For agentic eval cases that ask an agent to diagnose or fix something, the audit question is how much of the investigation the prompt hands over. This prompt supplies the log line, the failing test name and the file. With any of those included, the case measures whether the model can read a hint, and it does not measure whether the model can find one.

The developer reads through the diagnose-or-fix prompts and marks each that contains a log line, test name or file. Scores on the marked cases describe hint-reading, and those prompts are the ones to rewrite.